**`moq` above the quantity needed**

`moq` is the minimum order quantity on a supplier bid in Anthropic's claude-for-manufacturing plugin. The supplier-bid contract has both consuming skills flag a `moq` that exceeds the quantity in question, because "the price does not buy that quantity". The `supplier-quote-request` comparison puts the flag on the break whose quantity is below `moq`. The `quote-build` skill puts it on the outside-processing line when `moq` is above the quote's quantity. The field appears with its unit:

```yaml
moq: 50
moq_uom: each
```